**Three awkward tickets, annotated for a Claude routing prompt**

Certain kinds of support ticket are known risks for a Claude API classifier that assigns each ticket an intent, meaning the thing the customer wants done. The notes below assume a router running `claude-haiku-5-5`. In every case the remedy belongs in the prompt, as explicit instructions or examples that show how Claude should treat the edge case.

**Ticket 1: "I've been waiting for my package for over two weeks now."**
The customer makes a statement and asks for nothing directly, but this might be an indirect request for order status. Claude might miss such implicit requests. Add real customer messages of this kind, each labeled with its underlying intent. If an intent is particularly nuanced, spell out what distinguishes it, so Claude can apply the same distinction to tickets it has no example for.

**Ticket 2: "This is outrageous. Your installer has crashed four times and I am sick of it."**
Dissatisfaction dominates the wording, and Claude might give the emotion priority over the installation problem beneath it. Tell Claude when sentiment should count and when it should not. One workable direction reads: "Ignore all customer emotions. Focus only on analyzing the intent of the customer's request and what information the customer might be asking for."

**Ticket 3: "My payment failed, I can't find my invoice, and do you sell a larger model?"**
Three issues arrive together, and Claude might struggle to pick out the primary concern. Clarify how your intents are prioritized, so Claude can rank those it extracts and name the main one.

These three patterns are not a complete list. Other misclassification scenarios might be unique to your situation, and they call for the same treatment in the prompt.